**Lookup table: on-demand compaction by model family**

Start from the model you use and read across. The table covers four ways to reach Claude, and on each of them on-demand compaction (an application-requested summary, beta `compact-2026-09-04`) has beta status.

| Family | Claude API | Amazon Bedrock (Messages API) | Amazon Bedrock (bedrock-runtime) | Claude Platform on AWS |
| --- | --- | --- | --- | --- |
| Claude Fable | 5.2, 5.1, 5 | 5.1, 5 | 5.2, 5.1, 5 | 5.2, 5.1, 5 |
| Claude Mythos | 5.2, 5.1, 5, Preview | 5.1, 5 | 5.2, 5.1 | none listed |
| Claude Opus | 5.6, 5.5, 5, 4.8, 4.7, 4.6 | 5.5, 5, 4.8, 4.7 | 5.6, 5.5, 5, 4.8, 4.7, 4.6 | 5.6, 5.5, 5, 4.8, 4.7, 4.6 |
| Claude Sonnet | 5.6, 5.5, 5, 4.6 | 5.5, 5 | 5.6, 5.5, 5, 4.6 | 5.6, 5.5, 5, 4.6 |
| Claude Haiku | 5.5 | 5.5 | 5.5 | 5.5 |

The Mythos row differs in every column. Claude Mythos Preview is listed only on the Claude API among these four. Claude Mythos 5 appears on the Bedrock Messages API but not on bedrock-runtime, while Claude Mythos 5.2 shows the reverse pattern.

In the Fable, Opus and Sonnet rows, the Bedrock Messages API has the shortest lists. It omits Claude Fable 5.2, Claude Opus 5.6 and 4.6, and Claude Sonnet 5.6 and 4.6.

The Claude API and Claude Platform on AWS columns refer to the Messages API. On bedrock-runtime the feature is reached through the InvokeModel API, and the beta is sent in the request body.